A response from the Claude API may carry `next_page` and a boolean flag about remaining results at the same time. That combination is legitimate: some endpoints on the `page` scheme, the one most Claude Managed Agents (beta) lists use, send both, and others on that scheme do not. The flag is `has_more`, also returned by `after_id`/`before_id` endpoints such as Models and Message Batches. An endpoint's reference page states exactly which pagination fields it has.